# Briefing: Skill-Level Calls and the 409 Error in the Claude Skills API

**Subject.** This briefing covers the four skill-level operations of the Skills API on the Claude platform and one error that the API defines, `skill_read_blocked_undecryptable`.

**The operations.** Creating a skill means sending **POST** to `/v1/skills` (Create Skill), and listing skills means sending **GET** to the same path (List Skills). The other two operations act on one skill, which is named by the `{skill_id}` placeholder. Get Skill uses **GET** on `/v1/skills/{skill_id}`, and Delete Skill uses **DELETE** on that path.

```http
POST /v1/skills
GET /v1/skills
GET /v1/skills/{skill_id}
DELETE /v1/skills/{skill_id}
```

**The error.** The code `skill_read_blocked_undecryptable` comes with HTTP status 409. Anthropic's reference describes its meaning in one sentence: "A custom skill the request names is stored under an encryption key state the workspace cannot currently decrypt." Three points are contained in that wording. The skill concerned is a custom skill. It is one that the request itself names. The obstacle is the encryption key state under which the skill is stored, which the workspace is unable to decrypt at present.

**The details object.** The error has a field called `details`, whose type is `SkillReadBlockedUndecryptableErrorDetails`. That object has an `error_code` of its own, and its value is `"skill_read_blocked_undecryptable"`. The same string thus identifies the error and appears again inside `details`.